A sales operations engineer has an agent whose calendar tool, on an MCP server, needs someone to sign in. When a rep starts the session, a sign-in request shows up. When the session is created under a role for a nightly job, the same tool call just fails.

This is how MCP elicitation works in Claude Managed Agents on Amazon Bedrock (beta API). An `agent.mcp_elicitation` event means an MCP server needs a person to act, for example to sign in or give consent at a link, before finishing a tool call. That person signed in through an identity provider and created the session: the `person_actor` in `created_by`.

The service sends the event only if a person created the session and its agent names a gateway that takes the person's token. On any other session, such as one whose `created_by` is a `role_actor`, the call ends with an error result.